**Q: I just sent my first Claude request with four cache breakpoints. `cache_read_input_tokens` is 0 and `input_tokens` is almost nothing, even though my prompt is huge. Did I break something?**

Those numbers are expected for a first request with Claude prompt caching. With `cache_control` on the tools, instructions, RAG documents and final user message, the Messages API reports your large prompt under `cache_creation_input_tokens`, which covers all four cached segments: tools + instructions + RAG documents + conversation history. `cache_read_input_tokens` is 0 because there are no cache hits yet. As for `input_tokens`, it counts only the tokens after the final cache breakpoint. That breakpoint sits on your final user message, so the figure is near 0.